Eun-ji works three days a week as a designer in California and wants to know two things: how much time off she earns, and whether she can spend a month working abroad. Her first instinct is to type short keyword phrases, the way she would in a search box.

The policy-lookup skill in Anthropic's human-resources plugin offers two tips that point the other way. The first is to ask in plain language: "Can I work from Europe for a month?" is better than "international remote work policy." The second is to be specific: "PTO for part-time employees in California" gets a better answer than "PTO policy." Following both, Eun-ji phrases the travel question as she would say it aloud and adds her schedule and state to the other:

```
/policy-lookup PTO for part-time employees in California
```